**I can see environments I never made. Is that a permissions bug?** *I have the `user` role on our self-hosted Claude Managed Agents server, and I thought non-admins only saw their own things.*

That is expected. The rule about seeing only what you created covers agents, skills, sessions, vaults, and memory stores. Environments follow different rules. Callers with the `developer` or `user` role can list environments, read them, and run sessions in them.

Managing them is reserved. Creating, changing, or deleting an environment, and creating its keys, takes either the `admin` role or the server API key, the shared key that serves as an administrator credential. If you need a new environment or a change to an existing one, ask someone who holds `admin`.